**Q: Getting a file back in Rust: which call gives me the bytes, and which only describes the file?**

The Anthropic Rust SDK splits these into two methods on `client.files()`. For the contents, call `client.files().download(FileDownloadParams)`. It requests `GET /v1/files/{file_id}/content` and, once awaited, returns a `ByteStream`. For the description, call `client.files().retrieve_metadata(FileRetrieveMetadataParams)`, which requests `GET /v1/files/{file_id}` and returns `FileMetadata`. Watch the name of the second method: many resources in this SDK use plain `retrieve`, but the files resource calls it `retrieve_metadata`. The two URLs differ only by the `/content` suffix on the download path.